Handing a Claude Tag channel over to be managed outside Terraform shouldn't cost it its sessions and memory, yet simply deleting the resource block destroys the channel. The same deletion on a Bundle target detaches its Bundle. To keep either one, Terraform must forget the resource and not destroy it, and for a channel this works even while `deletion_protection` is `true`. Write a `removed` block, or run `terraform state rm` first and delete the block second. This concerns the beta Claude Tag API for Claude Enterprise organizations only.